**Q: Is there one universal key for everything on Claude Platform, or do model calls and org management use separate ones?**

Claude Platform has two kinds of API key, each named for its main job. Both are secrets that you create and then send with each request. They differ in which APIs they work with:

| Key | Works with |
| --- | --- |
| Developer API key | APIs that call Claude, such as Messages, Files, and Managed Agents |
| Admin API key | APIs that manage and report on an organization, such as the Admin API and the Compliance API |

An application that sends prompts with a key uses a Developer API key. An Admin API key can't call Claude.